At an endocrinology office, a coding supervisor worries about one kind of slip: the note says "type 2" diabetes, the top search hit reads "Type 1," and the wrong code lands on the claim because it came first.

Anthropic's `icd10-cm-skill`, in the Claude for Healthcare plugin of the `anthropics/healthcare` repository, uses this very case in its instructions for finding ICD-10-CM diagnosis codes. After calling `search_codes`, the search tool of the bundled ICD-10 Codes connector, Claude is told to take the first result whose description matches the note's wording.

A first result whose type, laterality or complication status contradicts the note is not a match. Claude then has two options under the skill: move to the next result, or refine the query once. The search is also bounded, because the skill says not to page through more than the top few results.